Step 6 of the content-strategy skill is called "Owner approval & iteration." The skill belongs to Anthropic's Small Business plugin, published in the GitHub repository anthropics/knowledge-work-plugins, and it produces a 30-day content brief from sales data. At this step Claude is told to present the brief to the business owner and ask three questions: "Does this match your gut?", "Anything to adjust?" and "Ready to feed this to social-content-engine for asset generation?" The last question refers to `social-content-engine`, another skill in the plugin.